An agricultural advice line answers farmers' pest questions by text message. Its builder uses Claude Sonnet 5.6 in one region and Claude Sonnet 5.5 in another, and she plans to give both the same backup for declined requests: an Opus model.

That plan doesn't fit the permitted fallback models on Claude Platform, which are the models allowed in a `fallbacks` list or in a retry that redeems fallback credit. The Sonnet models fall back only within their own family. Claude Sonnet 5.6 permits `claude-sonnet-5-5` and `claude-sonnet-5`. Claude Sonnet 5.5 permits `claude-sonnet-5` alone.

For one shared setting, `claude-sonnet-5` is the model that both regions accept. The Claude Sonnet 5.6 region can also use `claude-sonnet-5-5`. An Opus model remains possible only through her own retry sent without a credit token, which can go to any model.